A solar-installer proposal tool sends requests to Amazon Bedrock and to Claude Models on Google Cloud (Google managed). The company already has an organization on Claude Platform on AWS, and its lead developer would rather register installers there than set up one on the Claude API.

That works for both platforms. User profiles, the records that attribute requests to end customers, can be created in an organization on Claude Platform on AWS instead of one on the Claude API. The cost is visibility: user profiles on Claude Platform on AWS don't always report restrictions or bans, although both Amazon Bedrock and the Google-managed platform can refuse requests for a profile with an open restriction or ban. The developer weighs that before linking AWS accounts and Google Cloud projects, since the company can't unlink them itself.